# How to redeem a fallback credit token in the beta Claude Messages API

When the beta Claude Messages API refuses a request, the refusal's `stop_details` may carry a `fallback_credit_token`. Sending it on your retry gets the retry's cache-creation tokens, for the prefix that was warm on the refused model, billed at the cache-read rate.

1. **Read the token** from `stop_details` on the refused response.
2. **Check the conditions.** Redeem the token from the same organization and workspace, on the same platform, on an eligible fallback model, with the same request body, and within 5 minutes of the refusal. Any mismatch returns a 400.
3. **Choose a body form.** Either resend the body exactly, or extend it with one appended `assistant` message. That message holds the partial text and the paired server-tool blocks streamed before the refusal, with trailing whitespace stripped from the final text block. Requests with `output_format` set or with forced `tool_choice` can't use the appended form.
4. **Send the retry** with the token in the `fallback_credit_token` body parameter.

```json
{
  "model": "<eligible-fallback-model>",
  "max_tokens": 2048,
  "messages": [
    {"role": "user", "content": "Summarize the attached report."},
    {"role": "assistant", "content": "The report covers three areas:"}
  ],
  "fallback_credit_token": "<token-from-stop_details>"
}
```

5. **Handle the continuation error.** A token minted in the middle of a server-tool loop, whose partial content was continuable, can be redeemed only with the appended-assistant form. If an exact-body retry gets a 400 saying the token must be redeemed by continuing the partial response, send it again with the appended message.

Ending `messages` with an `assistant` turn is called prefill, and some models disallow it. When you use the appended-assistant form on such a model, the token also authorizes that one prefill.